**How long a retired encryption key has to stay usable**

Until `expires_at` is reached, an encryption key that a region of a Google-managed project has retired should remain usable. Retirement by the region does not mean that the customer can make the key unusable straight away. In the Claude API's beta Data Controls API for Claude on Google Cloud's Agent Platform, a key in this position appears as a `BetaGoogleManagedProjectRetiredKey`.